**Vaadin Skills: what the plugin contains**

Vaadin Skills is a plugin listed in the Claude marketplace. Its listing describes it as a set of skills and tools for building high-quality Vaadin 25 applications with Java/Flow, which the individual skill descriptions also call Vaadin Flow (Java). Five areas of work fall within its scope: theming, visual design, form layout, browserless UI testing, and reviewing code for workarounds in places where Vaadin already offers an API.

The plugin has two kinds of content. The first is a connection to the hosted Vaadin MCP (Model Context Protocol) server at mcp.vaadin.com, which supplies current Vaadin documentation and API lookup. The second is a group of skills, each devoted to one type of task. Five of them are listed:

- `aura-theme`
- `vaadin-browserless-testing`
- `vaadin-form-layout`
- `vaadin-frontend-design`
- `vaadin-usage-review`

Four of the names begin with `vaadin-`, and `aura-theme` is the exception.

Of the five areas, browserless UI testing most needs a definition. In this plugin, a browserless test is one that verifies a use case end to end inside the JVM (the Java Virtual Machine), with neither a browser nor a server involved. Writing tests of that kind for Vaadin Flow (Java) applications is the job of `vaadin-browserless-testing`. "End to end" and "browserless" both apply at once here: the test covers a whole use case, and it does so while staying inside the JVM.